**`params.cursor` in MCP list requests**

`params.cursor` is where a Model Context Protocol (MCP) client places the token it received as `nextCursor` in the previous list response. Sending it continues pagination from that position in the result set. An example for `resources/list` under the 2026-07-28 specification:

```json
{
  "jsonrpc": "2.0",
  "id": "124",
  "method": "resources/list",
  "params": {
    "cursor": "eyJwYWdlIjogM30="
  }
}
```

For brevity the `_meta` request metadata is left out here. Every real request MUST include the required `_meta` fields.